Comparing tile suppliers for a bathroom remodel usually costs a renovation estimator's agent about five dollars. To stop runaway comparisons, the developer wrote a timer that gives up after ten minutes, but elapsed time says little about money spent.

The setting that caps spending in Claude Managed Agents (beta) is `budget`, written `Budget` in C# and Go. Set it on each session and on each deployment, and size the cap to what you expect a run to cost. The amount is in cents: a five-dollar cap is "500", whereas "5" would mean five cents.

Pair the cap with monitoring. A webhook alert is recommended for the moment a session reaches its budget, so the estimator's team hears about a comparison that hit the limit. Deployments on Amazon Bedrock should check platform differences first, since some security settings there are unavailable or have other defaults.